**`/plugin marketplace add` for a GitHub marketplace**

In a Claude Code session, `/plugin marketplace add` followed by an `owner/repo` pair adds a plugin marketplace, a catalog of installable plugins, that is hosted on GitHub:

```text
/plugin marketplace add your-org/your-marketplace
```

The user's machine must have `git`. When the repository is private, `git` alone is not enough, and the user must also have been granted access to that repository.